**The agent ran `rm` on a memory file in our self-hosted Claude Managed Agents sandbox, and right afterwards the file was still in the store. Is delete sync broken? Our worker is in Go and we never configured deletes.**

That delay is expected. Delete propagation on `EnvironmentWorker` defaults to `"enabled"`, and in that mode a file vanishing locally doesn't trigger an immediate removal. The worker deletes it from the memory store only after a later sync confirms that the file is still gone. Syncs run after tool calls, at most once per interval, which is 15 s by default.

Because you never configured it, you're on that default. In the Go SDK, `environments.MemorySyncDeletionsEnabled` is the zero value of the `MemorySyncDeletions` field in `environments.EnvironmentWorkerOptions`, so an unset field means deletes do reach the store.